With a key for the parent organization, the `organization_uuid` field is `null` on the `compliance_api_accessed` activity that a Security posture read records. Such a key can name any linked organization in `GET /v1/compliance/organizations/{organization_id}/security_posture`, and the activity's `url` is what names the one that was read. The Compliance API records this activity when the request passes the key, scope, and version checks and has no query parameter.